**Q: I put a title above the settings block in my Claude Code `SKILL.md` to make it look tidy, and now the settings don't apply. Why?**

The opening `---` of the YAML frontmatter has to be on the first line of the file. When it isn't, Claude Code treats the whole file as skill content, including the `---` markers and the fields between them. Move the title below the closing marker, into the Markdown body:

```yaml
---
name: my-skill
description: What this skill does
---

# My skill

Your skill instructions here...
```

Confirm that line one is the marker itself, with no text or empty line ahead of it.